**Q: A cache probe is basically a dry run, so I can point it at production whenever I like. Correct?**

It isn't a dry run. A cache probe, the scratch script that sends one representative Claude API request twice to test prompt caching, makes real calls and spends real tokens. It may also execute your project's tools. If the request's tools mutate state, for instance by updating a database record, aim the probe at a scratch environment instead of production. Look through the tools in the request before the first run, and get approval for the spend if you're running it on someone else's project.